The coverage of Enterprise Frontier Safeguards (EFS) leaves out Claude Managed Agents session data. EFS lets an organization on Claude Platform bring its own storage and do its own safety review, but for Claude Managed Agents, Anthropic stores the data of every session. The prompts and responses in each session are part of what Anthropic stores.